A customs-paperwork helper running on Node.js logs an unexplained `TypeError` whenever the office network hiccups while Claude's answer is streaming. The developer hunts for a bug in their own code and finds none.

The request sets `stream: true`, and in that mode the Claude TypeScript SDK lets the runtime's own error, such as `TypeError`, surface when the connection drops mid-stream. Had the app used `client.messages.stream()`, the same drop would throw `AnthropicError`. `APIError` catches neither case, so the handler must match the streaming style in use.

Failures that happen before any response arrives use two other classes on `Anthropic`. `APIConnectionTimeoutError` means the SDK stopped waiting. `APIConnectionError` covers every such connection failure, that timeout included, so test for `APIConnectionTimeoutError` first if the two need different messages.